**After another model took over a refused request, what do I send on the next turn?**

*I'm building a chat on the Claude Messages API. One reply came back with a `fallback` block at the top of `content`. Should I strip it before adding the turn to my history?*

Leave it there. Server-side fallback, the beta feature that retries a refused request on another model within one API call, uses that block to mark where one model handed over to the next. Send the assistant turn back with the block in its original place. Later requests also keep the beta (`server-side-fallback-2026-07-01`) and the `fallbacks` field. In the Python SDK, these two arguments stay on each `client.beta.messages.create` call:

```python
fallbacks="default",
betas=["server-side-fallback-2026-07-01"],
```

Streamed responses that the first model partly wrote are the special case, since some blocks get left out.